Say reviewers find that some flagged messages in a Safety Case break policy and others don't. They still send Anthropic the required `determination` for the case overall, and they can add a separate ruling for each message. A ruling gives the `item_id`, its own `determination`, and a `policy_category` that is a category or `null`; a message ruled `no_violation` must have `null` there. In the beta Safety Cases API, these rulings go in the optional `verdicts` field.